Before leaving on holiday, an agency owner wants two colleagues to be able to run the automation that emails his customers. The build-agent skill's gotchas file, in Anthropic's Small Business plugin, calls such a skill a genuine hazard when it is run by someone who didn't build it and doesn't know its assumptions, and notes that the owner sharing it is not thinking about that. Replying only "Shared with your team." is the bad example. In the good example, Claude says whose account the email goes from, names the rule the skill assumes and recommends draft-only for teammates, leaving the decision to the owner:

```
Sharing this with Teri and Marcus. Worth knowing: it sends email from
whoever runs it, and it assumes the USD 50 skip rule you set.

Recommend I set it to draft-only for them — they'd review and send rather
than it going out automatically. Your call.
```